**`properties`**

`properties` is the object on a variant row of the claude-for-manufacturing variant manifest that holds whatever values the model could compute, such as mass, volume and bounding box. Each value carries its unit.

```yaml
properties:
  mass: { value: 0.412, uom: kg }
  volume: { value: 152.6, uom: cm3 }
  bounding_box: { x: 180, y: 96, z: 42, uom: mm }
```

A property the model could not compute is absent, not zero. A variant with `mass: 0` reads as massless rather than unmeasured and would win a lower-is-better weight criterion outright.